# Questions about consent-required keys in Claude Desktop on 3P

**What does "consent required" mean on a managed-configuration key?**
It concerns values that a bootstrap server returns to Claude Desktop on 3P. Such a value applies only after the user approves it.

**Are there exceptions?**
There are two. Approval is not needed when machine-scoped device management set the bootstrap server's address, and the `trustBootstrapDelivery` key overrides the default behavior.

**Do other delivery routes wait for approval?**
No. A value set in an MDM profile, the local configuration file or the Enterprise Admin Console needs none.

**Which cloud provider keys carry the label?**
Among others, `inferenceBedrockSsoRoleName`, `inferenceBedrockProfile`, `inferenceBedrockAwsDir`, `inferenceBedrockAwsCliPath`, `inferenceAnthropicAwsWorkspaceId` and `inferenceVertexProjectId`.

**How does this affect a Vertex AI deployment?**
Two string keys, both available since 1.2581.0, locate the models. The Google Cloud project ID for Vertex AI inference goes in `inferenceVertexProjectId`, shown as "GCP project ID". The GCP region where the Vertex AI Claude models are deployed goes in `inferenceVertexRegion`, shown as "GCP region". Only the project ID is consent required, so when a bootstrap server sends both, the project ID is the one that may wait for the user.

**Does the path to the AWS CLI have to be delivered at all?**
It is optional. `inferenceBedrockAwsCliPath` ("AWS CLI path", string, since 1.13576.0) takes an absolute path to the `aws` executable, and leaving it unset means `aws` is found on PATH.